**How Claude Code reaches the detail of a saved memory**

Saved memories are not all loaded when a Claude Code session starts. Claude reads the detail of a memory when a task related to it arises, and the `MEMORY.md` index lists the files that are available. You don't name these files, because Claude picks each filename when it saves the memory, one memory per file. In auto memory they are called topic files, and `user_role.md` under `~/.claude/projects/<project>/memory/` is an example of one.